Jamf's AI Department Scorecard is an interactive, self-contained HTML dashboard that the company's AI program team built with Claude. According to Anthropic's case study of Jamf, which manages and secures Apple devices, the scorecard processes data from Okta, Jamf's learning management system, usage reports, and Jira. The build took roughly eight hours. The alternative would have been an engineering ticket and an estimated two to four weeks of development. At the time of the case study, all 16 of Jamf's department leaders reviewed the scorecard weekly.